Trail maps in a ski resort's guest assistant come from a remote mapping tool. The PNG files haven't changed, yet after several feature releases the maps show up only some of the time.

The image may be fine while the request around it is the cause. With the MCP connector (beta), which connects the Messages API to remote Model Context Protocol (MCP) servers, and the `mcp-client-2026-11-21` header, the API can leave out a tool's image when:

- The request turns on tool result clearing.
- The tool returns the image after a fallback model has taken over.
- The request includes a tool or MCP server that the API recognizes as a health or finance service.

The developer can compare recent releases against these three: a clearing setting, a fallback model, a newly added tool or server. Whenever a map is omitted, a `text` block takes its place and the response continues.